The `config-guide` skill in the claude-tag-troubleshoot plugin ends with an optional follow-up. After explaining @Claude configuration, Claude can suggest that the user run `debug-plugins`, the plugin's in-container diagnostic skill, in a new Slack thread. The purpose is to confirm that the change actually took effect inside the container.